To put an Expo website or Expo Router API routes on the paid EAS Hosting service, the tasks include exporting the web bundle, running `eas deploy` for production and PR preview URLs, and managing environment secrets. The Expo plugin in the Claude marketplace groups this work under its `eas-hosting` skill.